**Dividing the six safety steps**

The browser toolset's six safety steps, for Claude's beta Python and TypeScript SDK classes, fall into two groups of three.

Applied by the SDK, using the policies and callable you pass:
- the URL policy for `navigate`
- confined uploads and downloads, or uploads left off
- `confirm` as a gate on consequential members

Supplied by your driver and deployment:
- request interception that uses the same URL rules
- egress policy on the container
- a dedicated container or VM for the browser host in each session